A crossword-testing bot routes every call that has a `text` field into one function that types the characters. Answers land correctly, but a call meant to press a key spells out the key's name in the grid.

The field has no single meaning in the browser use tool (`browser_toolset_20260801`) on the Claude API. The handler has to look at which member was called:

- For `type`, `text` is a literal string entered at the current focus.
- For `key` and `hold_key`, `text` names keys, such as `"Enter"` or `"ctrl+a"`.
- For `javascript_exec`, `text` is JavaScript code. This member is disabled by default and should stay off unless needed.

So when a supported model such as `claude-haiku-5-5` sends the input below, `type` enters five letters while `key` presses one key.

```json
{ "text": "Enter" }
```